Timing a recurring agent run down to the second is not supported in Claude Managed Agents scheduled deployments (beta); minute-level precision is the finest available. Within that limit, a developer states the recurrence as a cron pattern and says which timezone it is read in. Those two pieces are the `expression` and `timezone` values of the deployment's `schedule`, capitalized as `Expression` and `Timezone` when working in Go or C#.